When a demand letter is aimed at a customer or another known entity, it should clear conflicts before it is sent, per `~/.claude/plugins/config/claude-for-legal/litigation-legal/CLAUDE.md`. During intake Claude is told to raise that flag but not to perform the conflicts check, which sits in the matter-intake workflow or elsewhere outside the skill. This division between flagging and checking is defined by the `demand-intake` skill in the litigation-legal plugin, published in Anthropic's claude-for-legal GitHub repository.